A pattern can be real and recurring yet impossible to express in SQL, or lack a public rule to cite. Anthropic's anthropics/healthcare fraud-detection skill does not discard such a pattern when it proposes new detectors. Failing the determinism gate (gate 1) or the citation gate (gate 2) keeps it from becoming a deterministic detector, and the skill turns it into a markdown check for the judgment stage, known as an adjudicate-time check.